Six months after a deal review, a partner reopens the spreadsheet and cannot recall how one column's question was worded. The file can tell him. The Excel Output Spec of the tabular-review skill, in Anthropic's corporate-legal plugin (repository anthropics/claude-for-legal), includes a third sheet named `_schema` for this situation.

The `_schema` sheet lists the column definitions taken from `.review-schema.yaml`. Each review column gets one row, showing its id, label, type, options and prompt. The partner finds the row for the column in question and reads its prompt. The spec's stated purpose for the sheet is to make the file self-documenting: a partner who opens it six months later can see exactly what was asked.